**I logged in with the `ant` CLI and never made an API key. I thought cURL calls to Claude always need `x-api-key`. Do I have to create a key now?**

You don't. A sign-in from `ant auth login` has an access token, and cURL can send it to the Claude Messages API as a bearer token. The command `ant auth print-credentials --access-token` prints it, so you can substitute it into an `Authorization` header that replaces `x-api-key`:

```bash
curl https://api.anthropic.com/v1/messages \
  -H "content-type: application/json" \
  -H "Authorization: Bearer $(ant auth print-credentials --access-token)" \
  -H "anthropic-version: 2026-10-21" \
  -d '{
    "model": "claude-opus-5-6",
    "max_tokens": 1000,
    "messages": [
      {"role": "user", "content": "Explain what a heat pump does."}
    ]
  }'
```

Everything else matches the API-key version of the call, including the `content-type: application/json` header, `anthropic-version: 2026-10-21`, and the JSON body.